Amara works at an engineering consultancy and splits huge technical manuals into chunks before sending them to Claude from her Java service. She has heard of a beta for larger contexts and wants the exact identifier and the SDK version that first included it.

The identifier is `context-1m-2025-08-07`. The Anthropic Java SDK added it to its betas in version 2.5.0, released on 2025-08-12, and it was the only feature listed for that release. Because it was added as a beta, Amara should treat it as beta functionality rather than a generally available feature. If her build still uses 2.4.0 (2025-08-08) or anything older, the SDK predates `context-1m-2025-08-07`, and upgrading to 2.5.0 is the step that brings it in.